Renewal can be influenced through NPS (Net Promoter Score) and feedback, and the primary product user who has that influence is classified as an End User. Access can be controlled by another kind of contact, who must be navigated carefully and is classified as a Gatekeeper. Both definitions belong to the Spark persona classification in the Contact Signals guide, a reference file in the contact-research skill of the Common Room plugin for Claude.